**Q: build01 is on our allowlist, but Claude Desktop refuses the SSH session and the details mention two hostnames. Which one do I add?**

Add the first one. When Claude Desktop blocks a jump host (an intermediate host on the way to the destination), the error card's details read like this:

```text
SSH host "bastion.corp.example.com" is not allowed by your organization's managed settings. It is a jump host on the way to "build01".
```

Here `bastion.corp.example.com` is the jump host that `sshHostAllowlist` lacks, and `build01` is the destination. The allowlist needs an entry for the jump host as well as the target. Before you add it, read the warning about jump hosts and the allowlist in Claude Desktop's documentation, then list the first name in `sshHostAllowlist`.